**Just starting with the Claude API. How do I predict how much cached prompt I lose when I alter one request setting?**

Work out which tier the setting belongs to. The prompt cache has three tiers, in render order: tools, then system, then messages. A change invalidates its own tier and the ones below it, and leaves those above it usable. Changing tool definitions or the model loses all three. Editing the system prompt keeps the tools cache and loses system and messages. Changing `tool_choice`, images or message content loses only the messages cache. A `thinking` or `effort` change always loses messages, and whether it also loses tools and system depends on the model. Many parameter changes therefore leave part of the cache intact.